**Worked example: following Claude Code Security from enablement to archive**

An engineering lead wants a timeline of how her organization's Claude Code Security scanning has been used. She reads the Compliance API activity feed, `GET /v1/compliance/activities`, and finds four activity types that together tell the story.

1. **Scanning is turned on.** An activity of type `claude_code_security_center_config_updated` shows that Claude Code Security Center scanning was enabled or disabled for the organization. Here the boolean `enabled` is `true`, meaning Security Center is now enabled. The optional `environment_id` is present in this entry and identifies the environment used for security scanning.

2. **A project is created.** The type `claude_code_security_scan_project_updated` covers the life of a scan project: creation, archiving, unarchiving and migration to a new product experience. It also covers a user pausing or unpausing the project's scheduled scanning, lifting a billing pause, or changing the project's settings. Her first entry of this type reports the creation.

3. **Scans start.** A `claude_code_security_scan_created` activity records that a scan was started. Its `scan_id` is the tagged ID of the new scan, and its `scan_project_id` is the tagged ID of the project the scan belongs to. She groups these entries by project.

4. **Running scans are stopped.** A `claude_code_security_scan_cancelled` activity reports that in-flight scans were cancelled for a project. It gives `scan_project_id` and a numeric `scans_cancelled` field, so she matches it to the earlier entries through the project ID.

5. **The project is retired.** A final `claude_code_security_scan_project_updated` entry records that the project was archived.

A page of the feed can hold fewer than `limit` activities while `has_more` is `true`, so she keeps paging until `has_more` is `false`.